Two developers at an audiobook publisher disagree. One has been testing `claude-mythos-preview` and the other `claude-fable-5-2`, and both want listener comments to come back as tidy records of category and sentiment. Each suspects that the other's model will need its replies parsed by hand.

Neither will. Structured outputs, the Claude Platform feature that makes Claude's response follow a JSON schema sent with the request, work with both families. The supported Claude Mythos models are `claude-mythos-preview`, `claude-mythos-5`, `claude-mythos-5-1` and `claude-mythos-5-2`. The supported Claude Fable models are `claude-fable-5`, `claude-fable-5-1` and `claude-fable-5-2`. In the Python SDK, the two can share one Pydantic class, pass it as `output_format` to `client.messages.parse()`, put their preferred identifier in `model`, and read the record from `response.parsed_output`.